**When a request gets interrupted mid-reasoning, can I salvage a partial summary for my logs?**

*Batch of hard prompts on Claude Opus 5.6. Some use streaming, some don't. A few end early and I'd like to see how far Claude got.*

There is no partial summary to collect. Claude Opus 5.6 and Claude Sonnet 5.6 deliver a thinking block's summary after the reasoning ends, so reasoning that gets cut off leaves the block without one. The interruption can be a refusal, an error, or a limit such as `max_tokens`.

Switching modes won't help, since streaming and non-streaming Claude API requests behave the same way here. Make your logging accept an empty `thinking` field, and handle the interruption itself through the response's stop reason or the error event.